**Where to escalate a valid schema that keeps misbehaving**

*I've been going around in circles for days. My JSON schema for Claude structured outputs is valid, I've limited strict tools, flattened the nesting and split requests, and the trouble keeps coming back. Is there anyone I can actually ask, and what would they want from me?*

Yes, persistent problems with a valid schema are a case for Claude support. The page at https://support.claude.com/en/articles/9015913-how-to-get-support explains how to reach the team. Send your schema definition along with the report. This route is meant for schemas that are valid. If the API rejects yours with a 400 error instead, first remove the unsupported features and any nonstandard keyword that the error names.